`phone:write:call_queue_number` and `phone:delete:call_queue_number` are the granular OAuth scopes for a Zoom Phone call queue's phone numbers, each listed with an `:admin` or `:master` suffix. The write scope goes with Assign numbers to a call queue. The delete scope is shared by the call queue endpoints Unassign a phone number and Unassign all phone numbers. This mapping is given in the scopes reference of the Zoom plugin, a partner-built Claude plugin in anthropics/knowledge-work-plugins.